A freelance developer has built a live feed of Zoom events for a client's dashboard, and it has stopped updating the night before a demo. She wants to rule out the ordinary mistakes before reading through her whole codebase.

Zoom's partner-built plugin for Claude, kept in the anthropics/knowledge-work-plugins GitHub repository, has a document for this moment: the "WebSockets 5-Minute Preflight Runbook" at `skills/websockets/RUNBOOK.md`. It is meant to be used before deep debugging, because it catches common Zoom WebSockets failures quickly.

She should not mistake it for the skill's main file. The runbook calls itself an operational convention, recommended but not a required skill file. The standard entrypoint for an agent skill is `SKILL.md`, which also serves as a navigation convention for larger skill docs.